The confused deputy problem is a vulnerability that the Model Context Protocol (MCP) authorization specification (2026-07-28) ties to MCP servers acting as intermediaries to third-party APIs. Attackers can exploit a server in that intermediary position. The method involves stolen authorization codes, and the result is that the attacker obtains access tokens although the user never gave consent.